**Top-level versus tool-returned search results**

Top-level `search_result` blocks, sent in a user message through the Claude Messages API, suit content your application holds before the request goes out. That includes hits pre-fetched from your own search infrastructure, results cached from earlier queries, and material obtained from an external search service. The other method, returning `search_result` blocks from a custom tool, fits content that should be fetched at runtime. Both let the response cite your `source` and `title`. Managed Agents accepts only the tool route.